**Could someone paste a curl command for getting the plugin IDs of a Claude Tag Bundle? I'd like to try it from my terminal before writing any code.**

Here is the call to Get Bundle Plugins, a beta organization endpoint of the Claude API:

```bash
curl https://api.anthropic.com/v1/organizations/claude_tag/bundles/$BUNDLE_ID/plugins \
    -H 'anthropic-version: 2026-10-21' \
    -H 'anthropic-beta: experimental-claude-tag-2026-10-21' \
    -H "Authorization: Bearer $ANTHROPIC_API_KEY"
```

Set two shell variables first. `BUNDLE_ID` is the Bundle's identifier, which starts with `capp_`, and `ANTHROPIC_API_KEY` is your API key. The method is a GET, so the command has only the URL and headers. A successful response lists the identifiers of the Plugins the Bundle holds in `plugin_ids`.